**Q: So when one of the Enterprise Frontier Safeguards trips at Uber, it's Uber that decides what to do next, correct?**

Correct, by the account of Philip Martin, Uber's Chief Information Security Officer. In an Anthropic interview published October 13, 2026, he said that Enterprise Frontier Safeguards, which Uber worked on with Anthropic's team, give Uber control of its data, of risk mitigation, and of the actions it decides to take after a safeguard is triggered. When Anthropic walked Uber through the design, Martin said, it was clear that Anthropic had heard Uber's feedback. "You put us in the driver's seat," he told the interviewer. He also said he thinks Uber and Anthropic share a responsibility to make sure the models are used safely and effectively in the world.